An integrations engineer named Farid is connecting an agent to a tool server that expects its own custom word in front of the token in the request header. He searches the credential settings for a place to change that word and finds nothing.

The field does not exist. Claude Managed Agents vaults offer two credential types for MCP servers, `mcp_oauth` and `static_bearer`, and both present the token in the same form:

```
Authorization: Bearer <token>
```

Switching from one type to the other leaves the scheme unchanged, because neither has a field for another one. The Sentry triage quickstart in Anthropic's claude-quickstarts repository lists this among its gotchas, since some Sentry tokens need a different scheme. Farid has to confirm that his server accepts `Bearer` before relying on a vault credential to reach it.